**After someone signs in to Claude apps gateway, does Claude Code still send analytics to Anthropic? What about before they sign in?**

Once a session signs in to a Claude apps gateway (Anthropic's self-hosted gateway, included in the `claude` binary), Claude Code turns off the client analytics that it would send to Anthropic. The period before sign-in isn't covered by that behavior. To keep startup analytics off during that window too, administrators need to deliver `DISABLE_TELEMETRY` through the client-side managed settings on every device. The automatic shutoff described here is specific to Claude apps gateway. For other gateways, check Claude Code's default telemetry behavior for your API provider.